When an MCP server needs nothing more than one API key, it can read the key from an environment variable that the user sets once during setup, and throw an error if the variable is missing:

```typescript
const apiKey = process.env.UPSTREAM_API_KEY;
if (!apiKey) throw new Error("UPSTREAM_API_KEY not set");
```

Remote, local stdio and MCPB-packaged servers can all do this. Anthropic's `build-mcp-server` skill calls it Tier 1 (no auth or static API key) and says to stop there if it suffices. Above it sit Tier 2, OAuth 2.0 through CIMD (Client ID Metadata Document, preferred), and Tier 3, OAuth 2.0 through DCR (Dynamic Client Registration).